**Decision guide: finding the right tool name in Viberate music data**

Viberate music data is a Claude plugin for music industry data. Its marketplace listing says that the data spans radio along with Shazam, Deezer, Instagram, TikTok, YouTube and Spotify. This guide sorts part of its tool list by the words in each name, for someone whose questions are mostly about artists.

**If the task is a search,** choose by subject. The plugin offers `search_artists` for artists, `search_tracks` for tracks and `search_festivals` for festivals, and those three are its only search tools.

**If the task concerns artist data,** eight tools apply:

- Audience is named in `get_artist_audience`.
- Charts are named in `get_artist_chart`.
- Details are named in `get_artist_details`.
- Events are named in `get_artist_events`.
- Metrics are named in `get_artist_metrics`.
- Playlists are named in `get_artist_spotify_playlists`, which is the only artist tool with one of the covered services in its identifier.
- Tracks are named in two tools, `get_artist_tracks` and `get_artist_top_tracks_by_channel`.

**If the task concerns a subscription and not music,** look to a separate set of four. Buying corresponds to `buy_subscription`, cancelling to `cancel_subscription`, checking status to `get_subscription_status` and managing to `manage_subscription`. Three of these names put a verb directly before "subscription" and end there, while the status tool follows the `get_` pattern that the artist tools use.